Data Access logging in Cloud Audit Logs starts switched off, and it is the log type for most routes of Claude Models on Google Cloud (Anthropic managed). Those routes include messages, batches, files, skills, models, and Claude Managed Agents resources such as credential vaults. To capture them, open the project's audit log settings and enable Data Access logs for `claude.googleapis.com`. Select every Data Access log type, because different routes use different types.